**Reference card: `tool_choice` for a required tool call, by goal, model and SDK language**

Forced tool use is the Claude Messages API feature for situations where Claude has to call a tool even though it could answer on its own. It is set through `tool_choice`.

| Goal | Setting |
| --- | --- |
| One particular tool must run | Type `tool`, with the tool's `name` |
| Some tool must run, and Claude selects it | Type `any` |
| Some tool must run, with inputs that match its schema | Type `any`, plus `strict: true` on the tool definitions (strict tool use) |

**Model check.** All three rows fail with a 400 error on Claude Opus 5.6 and 5.5, Claude Sonnet 5.6 and 5.5, Claude Fable 5.2 and 5.1, and Claude Mythos 5.2 and 5.1. The third row is no exception, because it is built on `any`. Other models accept forcing, and Claude Opus 5 is one of them.

**Spelling check.**

| SDK language | Parameter name |
| --- | --- |
| Python | `tool_choice` |
| Java, PHP | `toolChoice` |
| C#, Go | `ToolChoice` |

**Pattern for the first row, in Python.** Naming a tool takes two parts: the definition is supplied in `tools`, and the same name is repeated in `tool_choice`.

```python
client = anthropic.Anthropic()

tools = [{
    "name": "get_weather",
    "description": "Get the current weather in a given location",
    "input_schema": {
        "type": "object",
        "properties": {"location": {
            "type": "string",
            "description": "The city and state, e.g. San Francisco, CA",
        }},
        "required": ["location"],
    },
}]

response = client.messages.create(
    model="claude-opus-5",
    max_tokens=1024,
    tools=tools,
    tool_choice={"type": "tool", "name": "get_weather"},
    messages=[{"role": "user", "content": "What's the weather like in San Francisco?"}],
)
print(response)
```

Replacing the `tool_choice` value with `{"type": "any"}` gives the second row. Changing the model to `claude-opus-5-6` turns either version into a 400 error.